**My company pays for Claude Team, so shouldn't I be able to get a human? I only ever get Fin.**

That depends on your role, not only on the plan. On Claude Team plans, members who aren't owners get support from Fin, Anthropic's AI support agent, and human specialist support isn't directly available for their seat type. Members of a Claude Console organization who aren't Admins are in the same position.

Escalation is still possible, just through someone else. If Fin can't resolve the issue, ask your account's Primary Owner, an Owner, or a Console Admin to contact Anthropic's human specialists on your behalf. They should include your work email address, any error messages or screenshots, and when the problem began.